**Hash-based and path-based allowlist rules for Claude Code on macOS**

File-hash rules and exact-path rules in macOS endpoint security software are fragile ways to allowlist Claude Code, because an update can break them. A hash rule fails to carry over since every release has a new hash. An exact-path rule has a similar weakness: the native installer, Homebrew, and the VS Code extension each place every version's binary at a new path. Matching on the Team ID (`Q6L2SF6YDW`) and signing identifier (`com.anthropic.claude-code`) instead gives a rule that continues to match after updates.